**My team codes in several languages, and I was about to write our own Claude API cheat sheet for Claude Code to consult. Does something like that exist already?**

Yes: the Claude API skill, released on April 29, 2026. It was an open-source Agent Skill that gave Claude up-to-date reference material for building on the Messages API and Claude Managed Agents, across eight languages.

The skill was bundled with Claude Code, so your team may not need a homemade version. It was also published in the Anthropic skills repository at https://github.com/anthropics/skills/tree/main/skills/claude-api, where you can read what it contains and check whether your languages are among the eight.